**Three Okta apps, three rules**

A build pipeline, a nightly batch job and a reporting service, each registered as its own Okta service app on one authorization server, all need to call the Claude API through Workload Identity Federation. They share an issuer, so one broad rule could cover all three, but that is the arrangement to avoid. The recommended layout keeps each app's matching conditions as narrow as its use case allows, inside the `match` block of its own federation rule.